Asked whether his client's holdings can be saved for a risk analysis, an advisor considers two replies: "yes, but exclude that unresolved fund" or "yes, if you delete it afterwards." The two lead to different results.

In the `/pre-meeting` skill of Anthropic's Claude for Financial Advisors plugin, agreement to save a portfolio means the advisor's own words in the current conversation. It can be a yes to the save request, picking the new-save option, agreement given the same way earlier in `/portfolio-rebalance-review` (accepting its current-against-proposed comparison included), or an unprompted "save whatever Advisor Center needs". A yes with a condition that Claude can meet, such as a proxy or an exclusion, is agreement with that condition. A yes on a condition that it can't meet, such as deleting afterwards, is not agreement; Claude says in a line that it can't, and nothing is saved.